An internal tools developer at a retail chain receives a record saying an admin updated the organization's statement about a security control. He has to choose where it fits in the company's event schema, Open Cybersecurity Schema Framework (OCSF) 1.6.0.

The record is an `org_security_control_attestation_updated` activity, a Security posture activity from Anthropic's Compliance API. An attestation is a person's statement about a control. Anthropic's mapping assigns this activity to the OCSF Entity Management class, whose events report an operation on a managed entity. In this case the managed entity is the organization's attestation for a security control.

Two constants place the event:

```json
{
  "class_uid": 3004,
  "category_uid": 3
}
```

The `class_uid` of `3004` means Entity Management, and the `category_uid` of `3` means Identity & Access Management. Neither value is read from the activity; the converter sets both.